**Q: Quickest way to pull Claude Tag out of just one channel that several of our Grid workspaces share?**

Run this slash command in that channel:

```
/remove @Claude
```

That takes Claude Tag out of that single channel. In a channel shared across workspaces in Slack Enterprise Grid, this is the control to use for one channel, because the channel's own enable switch or a blocked channel pattern can't be relied on to stop Claude for everyone there.

The removal isn't a lock, since a member can add Claude back. For a broader control, restrict who can use Claude, or turn off the enable switch at the top of the **General** tab under **Claude's access > Channels > Slack**.